A microbiologist spent years working out, in fine detail, a mechanism found in one unusual organism. The referees call it elegant but complain that it may not apply elsewhere.

This pattern is called "within-category confusion" in the Optimization Function Selection reference of the scientific-problem-selection skill, which ships in Anthropic's bio-research plugin. The referees accept that the work is basic science, but they want broad generality from a study that is specific but deep, because they think both axes are required. The skill's basic science framework has two axes, how much was learned and how general the object of study is, and a high score on either is enough. The remedy is an explicit acknowledgment: "While this may not be universal, the depth of mechanistic insight scores highly on the learning axis." In her response letter, she concedes the narrow scope and points to the depth.